**`Mail.ReadWrite`, `MailboxSettings.ReadWrite`, and `Calendars.ReadWrite`**

`Mail.ReadWrite`, a write scope of Claude Desktop's local Microsoft 365 connector, lets Claude create, update, and delete drafts; trash, untrash, and delete messages; and apply or remove categories on messages. In Claude Desktop 19.39161.0 or later it also covers marking messages as read or unread. `MailboxSettings.ReadWrite` enables creating and deleting mail filters, managing categories, and configuring automatic replies. `Calendars.ReadWrite` enables creating, updating, deleting, and responding to calendar events.